# Finding out who asked for a connector, with cURL

An IT lead at a Claude Enterprise organization wants to know which connectors members are requesting in claude.ai, and who made the requests. The Activity Feed gives only half the answer. It records `admin_request_created` with the member as actor and `request_type` set to `enable_connector`, but that activity leaves out the connector's name. The Admin API's Connectors API has the rest.

**Before you start.** The Connectors API is in beta for Claude Enterprise and is unavailable where HIPAA readiness is enabled. You need the Compliance API turned on and a Compliance Access Key with `read:compliance_org_data`.

**Step 1: list the requested connectors.**

```bash
curl --fail-with-body -sS \
  "https://api.anthropic.com/v1/organizations/connector_requests" \
  -H "x-api-key: $ANTHROPIC_COMPLIANCE_ACCESS_KEY" \
  -H "anthropic-version: 2026-10-21" \
  -H "anthropic-beta: ce-connectors-2026-09-16"
```

You get one entry per connector that current members asked for, with a status of `pending`, `approved` or `denied` and the person or party who decided.

**Step 2: copy the right ID.** Take the entry's `directory_connector.id`. That value fills `{directory_connector_id}` in request and block paths. It is a different thing from `{connector_id}`, which is a connector's own `id`.

**Step 3: list the requesters.**

```bash
curl --fail-with-body -sS \
  "https://api.anthropic.com/v1/organizations/connector_requests/$DIRECTORY_CONNECTOR_ID/requesters" \
  -H "x-api-key: $ANTHROPIC_COMPLIANCE_ACCESS_KEY" \
  -H "anthropic-version: 2026-10-21" \
  -H "anthropic-beta: ce-connectors-2026-09-16"
```

This returns an entry for each time a current member asked. A member named in an entry comes with a user ID, name and email address. Drop the `/requesters` suffix to fetch the request entry for that one connector.

Both calls return 404 Not Found if the `anthropic-beta` header is missing. To read a different linked organization, add the `organization_id` query parameter, which behaves as it does on Plugins API reads.